A developer writing reconnect logic for Zoom RTMS, which does not reconnect automatically, has two time limits to plan around. The media WebSocket gets 65 seconds, five more than the signaling WebSocket, which gets 60 seconds. The Zoom plugin for Claude, kept in the GitHub repository anthropics/knowledge-work-plugins, lists these per-connection timeouts in its RTMS guide under the heading Reconnection Window.